**Q: A colleague created a Claude for Government admin API key and we think it leaked. He's on vacation. Is he the only one who can revoke it?**

No, you don't need to wait for him. Owners, Primary Owners, and tenant administrators can revoke any of the organization's admin API keys, regardless of who created them. One of them can go to **Settings > Admin API keys** in the organization admin portal, find the key by its last characters, and revoke it.

Anthropic can also revoke a key, such as one that has leaked, whether it was created in the organization admin portal or the tenant admin portal. Revoking is immediate and can't be undone, so any tool that used the key needs a new one.